**Q: As I read the sample language in the clinical-trial-protocol skill's FDA template, an NIH Certificate of Confidentiality covers more than criminal cases and more people than the investigator. Have I got that right?**

A: You have. The example text in Section 10.1.3 of FDA-Clinical-Protocol-Template.md (anthropics/healthcare) says the certificate, issued by the National Institutes of Health (NIH), protects identifiable research information from forced disclosure. It allows the investigator and others who have access to research records to refuse to disclose identifying information on research participation in any civil, criminal, administrative, legislative or other proceeding, whether federal, state or local. The text adds that these certificates help achieve the research objectives and promote participation in studies by helping assure participants of confidentiality and privacy. The passage is marked "if applicable."